**Four mistaken beliefs about Claude API tools and prompt caching**

Prompt caching on the Claude API stores a request prefix in the order `tools`, `system`, `messages`, and a change at one level invalidates that level and everything after it. A `cache_control: {"type": "ephemeral"}` marker, called a breakpoint, sets where the cached prefix ends. These four beliefs about built-in tools do not match how the cache works.

*"Removing web search is harmless, because only adding it costs a cache miss."* The direction of the change makes no difference. A request that disables web search loses the system and messages caches, exactly as a request that enables it does.

*"A cache hit tells me what is in my code execution container."* It tells you nothing about that. The container that the code execution tool runs in has its own state, which is independent of the prompt cache. Reason about the two separately.

*"I can set a breakpoint on one member of the browser use toolset."* The members of that toolset load as a single definition, so the API does not accept `cache_control` inside a member's `configs` entry. Attach the marker to the browser use toolset entry.

*"The memory tool must have its own caching rules."* It has none. Memory is a standard client tool, as are bash and the text editor, and none of them interacts with prompt caching in a special way. The general rules still cover them: a marker on the last tool in the `tools` array caches every definition up to that point, and modifying tool definitions invalidates the entire cache.